The MCP Apps security model is the responsibility of the MCP Apps Working Group, which maintains the official Model Context Protocol (MCP) extension for interactive user interfaces. The model has five named parts: the threat model, sandboxing, security policy, permissions, and the auditability of UI-initiated actions. A related MCP community group, the Security IG, overlaps on sandboxing, permissions, and review of UI-initiated actions.